**Get IP Allowlist (Claude API, beta)**

Get IP Allowlist is a beta endpoint of the Claude API, called as `GET /v1/organizations/ip_allowlist`. It returns two things about an organization: the IP allowlist itself, meaning the address ranges the organization allows, and whether that list is currently enforced. Because the endpoint is in beta, each call has to carry the header `anthropic-beta: admin-ip-allowlist-2026-10-22`. The endpoint is part of the IP Allowlist API, which Claude Enterprise and Claude Console organizations can use. Organizations managed through a cloud provider cannot use it.